Quality assurance (QA) procedures in Section 10.8 of the clinical-trial-protocol skill (Anthropic's `anthropics/life-sciences` repository) fall into three groups. Standard operating procedures (SOPs) exist for both sponsor and site, and training on them is required. Training includes a site initiation meeting for investigators and coordinators, protocol training, electronic case report form (eCRF) training, ICH-GCP (good clinical practice) training for all study staff, and training on intervention administration, especially for devices. Audits cover periodic site audits by the sponsor's QA department and FDA inspections, for cause or routine; sites keep inspection-ready study files.